**Internal support channels for Claude Enterprise**

Internal support channels are the ongoing help infrastructure that an organization sets up for its own Claude users. Anthropic recommends five of them for a Claude Enterprise deployment: a dedicated Slack or Teams channel for Claude questions and tips, weekly office hours with champions or power users, IT helpdesk integration for access and technical issues, monthly user group meetings to share best practices, and a dedicated Claude Code support channel for developer-specific questions. Champions are enthusiastic early adopters who help drive adoption across their teams.